Several desktop steps can reach an application at once: `claude-opus-5-6` may plan a click, a text entry and a closing screenshot, then return all three `tool_use` blocks together. A developer who knows parallel tool use will recognize the format, since it is identical, but must not reuse concurrent execution here. Each block runs only after the previous one, in sequence. With the computer use toolset `computer_toolset_20260801` on the Claude API, such a multi-block response is called a batch action.